**Mock interview: four questions on legacy thinking budgets in the Claude API**

*The interviewer describes an inventory assistant that calls the Messages API with `thinking` set to `{"type": "enabled", "budget_tokens": 40000}`. This is extended thinking, a deprecated feature.*

**Interviewer:** Large runs sometimes time out. What would you look at first?

**Candidate:** The size of the budget. Anything above 32,000 tokens should go through batch processing to avoid timeouts, and 40,000 is past that line.

**Interviewer:** A colleague wants to guarantee that the stock-lookup tool is called, so he forces the call. Good idea?

**Candidate:** Not with extended thinking on. A forced tool call returns an error in that mode. I would also tell him that thinking between tool calls needs a beta under extended thinking, in case he expects reasoning after each lookup.

**Interviewer:** We then point the same request at a Claude 4.7 model and change nothing else. What comes back?

**Candidate:** A 400 error. Claude 4.7 and later models have no support for extended thinking, and they reject a request with type `"enabled"` and `budget_tokens`. It is expected behavior, so retrying or resizing the budget won't help. Adaptive thinking is the recommended replacement.

**Interviewer:** Show me the change.

**Candidate:** There are three edits. I drop the budget, set the type to `"adaptive"`, and choose an effort level. The `thinking` value becomes this:

```json
{"type": "adaptive"}
```

Some behavior differs after the move, so I would read the extended thinking migration guide and rerun our tests before shipping.